An IT administrator runs a Claude apps gateway against Amazon Bedrock in AWS GovCloud (US). His `models` block in `gateway.yaml` is short, and on review he notices it lacks the Haiku model that Claude Code uses for background tasks.

When the block omits either that Haiku model or Claude Code's default model, a GovCloud setup needs a policy. Policies are the gateway's managed settings, defined by identity provider group in the `managed` section. He sets the policy's `availableModels` key to the `id` of each entry in his `models` block, and then has sessions start on a model the policy allows.

Before adding it, he checks how else his developers receive managed settings, because the first policy added to the gateway can turn off settings from other managed sources.